**For one eval variant I only changed my tool definitions. How would I record that in `summary.json` for the claude-api skill's report builder, and which other keys does the file take?**

Set `target` to `"tools"`. That field accepts exactly four values: `"system_prompt"`, `"skill"`, `"tools"` and `"code"`. The remaining keys in the file are `description`, `label` and `suspicious`, which gives this overall shape:

```
{"description", "label", "target": "system_prompt"|"skill"|"tools"|"code", "suspicious"}
```

The file as a whole is optional in a variant directory. When a variant has no `summary.json`, the builder falls back to the first line of that variant's `change.md`, the note that explains what changed and why.